`prompt`, `tool_call` and `file` are the three events of Inference hooks for Claude Enterprise, and each one asks the organization's AI security server for an allow or deny verdict ahead of the action it guards.

- `prompt` fires once for each governed inference request, before inference starts.
- `tool_call` fires when Claude's response contains tool calls, before any of them runs, and only with **Validate tool calls** on.
- `file` fires before a file covered by a file check (beta) is stored, and only with **Check files** on.